svg-export is a component of the SVG Logo & Icon Maker plugin in the Claude marketplace. Its description says to use it before drawing or converting an SVG that has to become a PNG, PDF or EPS file. The examples given are a logo, icon, badge, sticker, label, sign or diagram. It is also intended for a case that arises afterward, when an exported SVG came out black.